A code-review bot resends refused requests to another Claude model with the refusal's credit token, and the API keeps answering:

```text
fallback_credit_token: request body (including render-shaping fields such as tool_choice/thinking) does not match the original refused request
```

The developer suspects his JSON serializer and spends an afternoon sorting keys and stripping spaces. That work can't fix it, because key order and whitespace don't matter for the match.

Fallback credit (beta, header `fallback-credit-2026-07-01`) spares a retry from paying to cache the conversation twice, and it checks the retry against the refused request. The way to debug a mismatch is to log both request bodies and both `anthropic-beta` headers, then compare them. The headers count because a beta sent on only one request can produce the same message as a body difference. In the bodies, he should look for a changed field or message, including removed thinking blocks.